Rewriting working code needs a justification, and the maintainer of a dance studio's class-scheduling assistant wants evidence first. His Python file keeps argument definitions at the top, functions further down and a `while` loop below, and he wonders whether a shorter design would change what users see.

Anthropic's "Build a tool-using agent" tutorial offers a direct comparison. Its calendar agent, running `claude-opus-5-6`, is built in five stages called rings. Ring 3 uses a hand-written loop; Ring 5 uses the tool runner, the SDK abstraction at `client.beta.messages.tool_runner()` in the beta namespace. The output of Ring 5 is identical to Ring 3's. The code differs: roughly half the lines, no manual loop, and a schema living beside the implementation.

To get there, he decorates each function with `@beta_tool`, which derives the schema from the signature, passes the functions as `tools`, and calls `.until_done()`.